A host named `webprod01` isn't treated as a sensitive target by default in Claude Code's auto mode, while one named `prod-db` is. The difference is that the classifier looks for `prod` or `production` standing as a whole word in a host or namespace name, and in `webprod01` those letters are only part of a longer word. This behavior is the default for the Sensitive remote targets entry of `autoMode.environment`, where you name what counts as production.